An object like `{"type": "custom"}` where your parser expected a plain string signals a current-shape response from the Claude Skills API, sent without the `skills-2025-10-02` header. The beta gives that value as `"custom"` or `"anthropic"`, and the current example catalog value is `"anthropic_example"`. The field in question is the Agent Skill's `source`. Version objects lose a field in the same switch: the one that always repeated the Skill `name`, called `directory`.